**Q: Our specs live in Confluence and our tickets live in Jira. Do I need to hunt down two different integrations to get both into Claude Code?**

One server handles both. mcp-atlassian is an existing MCP (Model Context Protocol) server that allows Claude in Claude Code to access Confluence as well as Jira. Reading ticket requirements from Jira is one example of what such a connection is for. Claude Code already includes the MCP client that talks to servers like this, so you stop any running session, register the server through `claude mcp add` with a name and a start command, and restart Claude Code to connect.